**Where Zoom's official Video SDK samples for Windows live**

A developer looking for Zoom's own example code for the Video SDK on Windows will find it at https://github.com/zoom/videosdk-windows-rawdata-sample. The samples there cover tasks such as joining a session, capturing raw video and audio, and injecting custom media. A reference guide to these applications ships inside the Video SDK Windows skill of the Zoom plugin for Claude, one of the partner-built plugins in Anthropic's knowledge-work-plugins repository on GitHub.